**Spotting invalidated blocks without `block_binding` on Claude Sonnet 5.5**

Suppose you want to learn which replayed thinking blocks no longer match an edited history, and Claude Sonnet 5.5 answers with a 400 whenever you add `block_binding`. Leave `block_binding` out and send only the preserved-thinking beta header; provided the request draws no error, the failing blocks come back as `thinking_mismatch_allowed` entries. You cannot have them removed through `drop_block` in this mode. The thinking type responsible for the conflict is Claude Sonnet 5.5's replacement for `"disabled"`, named `"between_tools"`.